**Channel instructions** is a field on the Claude Tag Configure page, the claude.ai page for one Slack channel that opens from the **Configure** link in the footer of Claude's channel replies. It holds the instructions for that single channel. A person can edit the field if they are in the Slack channel and are also a member of the Claude organization. The exception is when an admin has restricted editing to admins, in which case ordinary members can't change it.